"Can you just show me whether people are using it?" The head of a culinary school puts the question to the one developer on staff, who is busy rebuilding the enrollment site and has no time for a reporting script. The school uses Claude Enterprise.

No code is needed for this. The Analytics dashboard in claude.ai (https://claude.ai/analytics/activity) shows engagement and adoption data inside the product, whereas the Claude Enterprise Analytics API is the programmatic route to engagement and adoption data. The developer can send the link and move on. A different tool covers a different level of detail: for governance and auditing use cases, meaning individual user actions, raw activity events, and conversation content, the Compliance API is the one to use instead of the analytics APIs.